Events that land in one burst after a long wait point to the HTTP layer when streaming with the Anthropic PHP SDK. The PSR-18 client in use (PSR-18 is the HTTP client standard that the SDK relies on) is buffering the Claude API response body instead of returning it incrementally. Installing Guzzle resolves the symptom. The alternative is to supply a streaming-capable PSR-18 client directly, using the request option named `streamingTransporter`.

```php
use Anthropic\RequestOptions;

// $myStreamingClient is a streaming-capable PSR-18 client
$client = new Client(
    requestOptions: RequestOptions::with(streamingTransporter: $myStreamingClient),
);
```